**Claude Tag has a setting in one Slack channel that nobody remembers choosing. Can I trace it from code and fix it?**

You can if your organization is on Claude Enterprise. The Claude Tag API, released in beta on October 23, 2026, shows which settings apply in a channel and where each one comes from, which answers the tracing question. Its `/v1/organizations/claude_tag/` endpoints also read and change Claude Tag settings on Slack channels and Slack workspaces, and they attach Access bundles.

Send the `experimental-claude-tag-2026-10-21` beta header. Authenticate with an Admin API key that your primary owner creates in claude.ai with the `read:claude_tag` or `write:claude_tag` scope. Claude Platform (Claude Console) organizations could not use this API.